**For the `marketplace` part of a Claude Code VS Code plugin link, I just type the marketplace's name, right?**

No, the name isn't accepted. The `marketplace` query parameter of the Claude Code VS Code extension's `install-plugin` URL takes the marketplace's source, in one of three forms:

- a GitHub `owner/repo`
- an `https://` URL
- a git SSH address such as `git@github.com:owner/repo.git`

This link uses the GitHub form:

```text
vscode://anthropic.claude-code/install-plugin?plugin=code-review&marketplace=anthropics/claude-plugins-official
```

If a link fails with `Invalid plugin installation URL`, check whether you put a name where the source belongs. You can also omit the parameter, in which case it defaults to `anthropics/claude-plugins-official`.